A support manager named Tomasz has two busy Slack threads open in his team's public channel, and Claude is taking part in both. One has spawned a side question about refund wording that should stay with his team. The other belongs with the billing group in their own channel.

The `!fork` command in Claude Tag (Claude in Slack) handles both cases, because it comes in two forms:

```text
@Claude !fork <prompt>
@Claude !fork #channel <prompt>
```

With no channel named, the new thread begins in the same channel, which suits the refund question. With a channel named, the conversation moves on in that channel instead. For the second thread Tomasz sends `@Claude !fork #billing review this invoice dispute`, choosing `#billing` from Slack's autocomplete. That destination has to be public, with both Tomasz and Claude as members.